**Input and output token rates for Claude models**

Input tokens and output tokens are the two kinds of tokens that Claude models bill separately. A token is a piece of the text that a model processes. Each Claude model has one rate for input tokens and another for output tokens, and both rates are quoted per million tokens. Claude's pricing page lists the rates that apply today, so check it before working out what a call costs.